**Go SDK. Need a Managed Agents agent with zero tools. Leaving `Tools` out of the update did nothing.**

That's expected, since omitted fields are preserved. To empty an array field on a Claude Managed Agents (beta) agent, send an empty array or an explicit null. For `Tools` in Go, the null value is:

```go
param.NullSlice[[]anthropic.BetaAgentUpdateParamsToolUnion]()
```

Other SDKs clear `tools` with `None` in Python, `nil` in Ruby, `Optional.empty()` in Java and `Nullable::Null` in Rust. The empty-array-or-null rule covers all three array fields: `tools`, `mcp_servers` and `skills`. Any array you send fully replaces the stored one, so a list with one entry leaves the agent with only that entry.